**Questions new subscribers ask while signing up for Claude Platform on AWS**

Claude Platform on AWS is the Anthropic-operated Claude API reached through an AWS account. Sign-up begins in the AWS Console and continues with the setup of an Anthropic organization.

*The page says "Sign-up in progress" and nothing moves. Has it frozen?*
No. The banner is static and has no progress bar. AWS needs a few minutes to provision the account.

*My first submit produced "Sign-up failed: Failed to enable OutboundWebIdentityFederation". Do I start over?*
Click **Continue** a second time. The IAM enablement can take a moment to take effect, which is why the first attempt can show this banner.

*The emailed setup link opened a page reading "Signed in as a different account". What now?*
Choose **Log out and continue**. The page then reauthenticates you with the email address that you typed during organization setup.

*"Not found" flashed up while I was signing in. Is something missing?*
That message might appear briefly during the redirect, and you can dismiss it.

*Where does a workspace come from, and where is its ID?*
Once account setup is finished, you create the workspace from the AWS Console. Each workspace is bound to one AWS region. The ID is listed in two places: under **Workspaces** in the Claude Console, and in the **Workspaces** section of the AWS Console service page.

*I made an API call, yet the Usage page is empty. Was the call lost?*
Usage data can take a few minutes to show up in the Claude Console after the first call, so check again shortly.